A hand-edited MCP Inspector catalog file can look different after the Inspector saves it, for two reasons. First, settings equal to their defaults disappear, so a line such as `"modernLogLevel": "debug"` is dropped; the aim is minimal diffs. Second, the short transport name is expanded. The Inspector reads `"type": "http"` as an alias and records it as `"type": "streamable-http"`. A file passed with `--config` is never written, so this rewriting concerns catalogs.